**Getting validated JSON while streaming with the Claude Agent SDK**

Suppose a program streams an agent's progress live and also needs validated, typed JSON at the end. With partial messages turned on (`include_partial_messages` in Python, `includePartialMessages` in TypeScript), the Claude Agent SDK sends pieces of that JSON early as `input_json_delta` chunks, but no validation has been applied to them. The program takes its validated data from the last step instead: the `structured_output` field of the final `ResultMessage`. This Python function separates the two:

```python
from claude_agent_sdk import ResultMessage
from claude_agent_sdk.types import StreamEvent


def handle(message):
    if isinstance(message, StreamEvent):
        delta = message.event.get("delta", {})
        if delta.get("type") == "input_json_delta":
            print("unvalidated:", delta.get("partial_json", ""))
    elif isinstance(message, ResultMessage):
        print("validated:", message.structured_output)
```